Literature reviews that once took days are going faster at a medicines company whose testimonial appears on Anthropic's life sciences page. In the company's words, "speed matters because patients are waiting for new medicines," and it said its teams are freed to concentrate on advancing science and technology. It attributed the change to connecting trusted resources like PubMed, by way of a protocol called MCP, to Claude.